Omar, a DevOps engineer, used an agent to rework a piece of Model Context Protocol (MCP) tooling. He assumes that the project's rules on AI help are meant for the specification and that a tooling repository is too peripheral to be covered.

The scope is wider than he thinks. The MCP AI Contribution Policy applies to all repositories in the `modelcontextprotocol` organization on GitHub, at github.com/modelcontextprotocol. That includes the specification, the SDKs, the reference servers and the tooling. If the repository belongs to that organization, the policy governs his contribution. Omar therefore discloses the agent's help and its extent in his tooling pull request, just as he would for a specification change, and he keeps AI-generated comments and replies out of the review thread.